Banking reconciliation was named as the next item on the roadmap for Qonto's AI agents in Anthropic's case study on how Qonto uses Claude. The case study describes it as one of the most painful tasks for Qonto's customers, who are solopreneurs, freelancers, newly created companies and small teams. At that point the agents in the Qonto app already prepared payroll transfers, drafted invoices and answered questions about transactions, while reconciliation was planned work that lay ahead.